`mcp_set_servers` changed how it reports failed connections in version 0.3.257 of the Claude Agent SDK for TypeScript. An MCP server whose connection attempt throws had been listed only under `errors`. The change made it appear under `added` as well, with a `failed` row in `mcp_status`. A server's presence in `added` therefore does not show that its connection succeeded.